To decide that a directory can be trusted as a memory store mount, the Python SDK relies on a file placed inside it. That file is never synced with the server, and an agent working in the directory has no need to pay attention to it. Every mount contains one, including the mounts created in the claude-quickstarts docker-memory demo under `/mnt/memory/<store-slug>`. The marker's name is `.anthropic-memory-store`.